An open-source maintainer studies how companies move internal work into public view. Looking at Anthropic's collection of staff setups and demos, he asks where its content originates and who presses the button.

The README of anthropics/claude-code-playground describes the process. Entries are staged in a private source repository, which is the source of truth, and they are exported to the public GitHub repository by hand. Each export follows three steps:

1. A maintainer starts from a clean, up-to-date checkout of the private `main`.
2. The maintainer reviews the full diff of the export against a checkout of the public repository.
3. The maintainer commits and pushes the result themselves.

The public repository that he is reading is thus an export of the private one, and a person reviews the complete set of changes for each export before pushing it.